Every night a veterinary clinic chain's batch job on Cloud Run drafts appointment follow-up notes. Its developer would like the job to prove who it is using the identity Google already gives it, and to receive access that expires quickly.

Workload Identity Federation (WIF) with Google Cloud does this for the Claude API. The job obtains a Google-signed identity token and trades it at `POST /v1/oauth/token` for a short-lived Claude API access token.

Two things are set up beforehand. The Google issuer, `https://accounts.google.com`, is registered with Anthropic, and the job's Google service account is bound to an Anthropic service account through a federation rule. In the Claude Console, the **Workload identity** page offers **Connect workload** and a **Google Cloud** tile, whose wizard creates these resources. Teams using Claude Models on Google Cloud (Anthropic managed) skip this and authenticate with Google Cloud credentials.